Questions that employees ask and financial documents that come in are two separate kinds of work at a private markets fund administrator, and Alter Domus built one Claude-based capability for each. Incoming documents go to a processing engine. Employees' questions go to an internal AI assistant, which the company calls DomusAI. Anthropic's case study on Alter Domus describes both.